**Q: TypeScript shop here. Fastest sensible way to start with `computer_toolset_20260801`?**

Begin with the SDK toolsets. The TypeScript SDK, like the Python SDK, has a computer toolset class for `computer_toolset_20260801`, the version of Claude's computer use tool that provides 17 member tools for screenshots, mouse and keyboard. That class is in beta, so factor that in before you depend on it. A partner's integration is the other recommended place to start. Either route suits developers who don't intend to process the tool calls on their own. The alternative is handling the calls yourself: your code reads each `tool_use` block marked `"toolset_name": "computer"`, performs the action, and returns a matching `tool_result`.